**Filed a ticket with our network team; they see nothing blocked.** Code in a `limited` cloud sandbox on Claude Managed Agents (beta) calls the Claude API and receives a 403 with this text:

```
Access restricted by network policy. Contact IT Administrator.
```

Who is sending it?

**Answer:** The Claude API sends it. Among the calls restricted from `limited` sandboxes with status 403, vault requests and memory requests have messages of their own, and this sentence is what the remaining ones return. Since it originates at the API, adjusting the hosts the environment allows through `allowed_hosts` leaves it in place. Move the call out of the sandbox, and don't turn on `unrestricted` networking as a workaround, because anything in the sandbox could then leave it. A 403 that names a blocked host is a different error.